**Q: My provisioning job retries on timeouts. Will calling the Claude Tag channel setup endpoint twice create duplicates? Also, which ID do I use afterwards?**

Retrying is safe. In the Claude Tag API (beta, Claude Enterprise plans), when `POST /v1/organizations/claude_tag/slack_channels` targets a Slack channel that is already set up, it applies the settings you sent and returns the same channel.

For later requests, use the `id` in the setup response. It starts with `slch_`, and it is different from Slack's own channel ID, such as `C05HJKL6MNP`. Store it, for example as `CHANNEL_ID`, and put it in the path `/v1/organizations/claude_tag/slack_channels/$CHANNEL_ID` when you read or change that channel's settings.